Testing an old intranet server ahead of the Claude Desktop older-servers change, a web administrator gets `Cipher is (NONE)` from this check, run with OpenSSL 3 or later:

```bash
openssl s_client -connect git.example.com:443 \
  -cipher ECDHE+AESGCM -groups P-256:P-384:P-521 \
  </dev/null 2>&1 | grep -E 'Cipher is|sigalg'
```

Before editing the server, she confirms that the port is right and that no firewall or proxy blocks the connection. Then she turns on ECDHE cipher suites that use AES-GCM and turns on the P-384 curve, keeping the server's current cipher suites turned on too. If the server's certificate has a DSA key, she replaces it with an ECDSA or RSA certificate. She reruns the check after each change. In Claude for Government and Claude Desktop on third-party (3P), servers should be ready by January 4, 2027.